**Two minutes or twenty: choosing a setup path**

Two minutes is enough to become productive with a Claude for Legal plugin if the user picks the **quick start** option and refines the setup afterward. The fuller path needs 10–20 minutes for each plugin and works from seed documents the user points to, such as a prior review memo, a playbook or a signed master services agreement (MSA). Supplying more of that material is better, per the repository's README. Both paths belong to the plugin's cold-start interview.